`ant` is the name of Anthropic's command-line tool for Claude Platform, also called the Anthropic CLI. Its coverage follows the API itself: every API resource is exposed as a subcommand. Two of its commands are `ant apply`, which keeps resources such as agents and environments as version-controlled files, and `ant beta:sessions connect`, an interactive viewer for a session.